Kwame, a backend engineer, had named his preferred agent in his Claude Code settings file. He wanted the sessions he sent off from the agents view to run as that agent too, with an occasional exception for documentation jobs.

Claude Code 2.1.157, released May 29, 2026, covered both wishes. In that version, `claude agents`, the command that opens the agents view, began honoring the `agent` field in `settings.json` for dispatched sessions, the sessions started from that view. The release also provided `--agent <name>` to override the field.

So the `agent` field in `settings.json` supplied Kwame's usual choice for dispatched sessions. When he wanted a different one, such as an agent of his called `docs-writer`, he passed `--agent docs-writer`, and the flag took precedence over the setting.